**Policy cheat sheets from Claude Cowork**

Claude Cowork in the Claude desktop app can read each policy in a folder and write a cheat sheet for audit walkthroughs, to be used when auditors ask questions. A sample prompt is: "Read our policies folder and create a one-page reference doc. For each policy: what it covers, last updated date, and the 2-3 key requirements I should be able to explain."